**Q: How do I stop or rewrite a tool call before it runs? TypeScript Agent SDK.**

Return `hookSpecificOutput` from a `PreToolUse` hook. With `hookEventName: "PreToolUse"`, the TypeScript Agent SDK accepts four optional fields:

- `permissionDecision`, which is one of `"allow"`, `"deny"`, `"ask"` or `"defer"`
- `permissionDecisionReason`, a string
- `updatedInput`, a `Record<string, unknown>`
- `additionalContext`, a string

A denial looks like this:

```typescript
return {
  hookSpecificOutput: {
    hookEventName: "PreToolUse",
    permissionDecision: "deny",
    permissionDecisionReason: "Build output is regenerated, so don't edit it.",
  },
};
```

For changed tool input, use `updatedInput`. These fields sit inside `hookSpecificOutput` and are separate from the top-level `decision` field, whose values are `"approve"` and `"block"`.